`aws_account_id` is the Anthropic Terraform provider argument that holds the ID of the AWS account to manage. It is required when `platform` is `aws` or `bedrock`. The provider stops if the credentials belong to another account, and the value `unchecked` skips that check. When `platform` is `aws`, using an API key requires `unchecked`. On Bedrock, `aws_account_id = "unchecked"` leaves the provider unable to tell whether a resource belongs to another AWS account.